The guard in a comic-shop pull-list assistant was added in a hurry. It inspects file locations when the assistant reads or creates a note, and skips the check when a note is moved, edited or removed.

The shop's app uses Claude's memory tool, where Claude requests file operations under `/memories` and the app's handler executes them. Partial checking leaves that handler open to directory traversal, an attack in which a crafted path climbs out of the intended folder. This request would pass straight through the shop's unguarded branch:

```json
{
  "command": "delete",
  "path": "/memories/../../secrets.env"
}
```

The path begins with `/memories` yet reaches a file outside it. The handler must validate every path in every command: `view`, `create`, `str_replace`, `insert`, `delete` and `rename`. For `rename` that means two values, `old_path` and `new_path`.